**Q: My Linux bot built on the Zoom Video SDK is done with its work. In what order do I shut things down, and what is that boolean on the leave call?**

The example in the Zoom plugin's video-sdk skill, from Anthropic's knowledge-work-plugins repository, tears down in three steps, where `video_sdk_obj` is the `IZoomVideoSDK` root object:

```cpp
video_sdk_obj->leaveSession(false);
video_sdk_obj->cleanup();
DestroyZoomVideoSDKObj();
```

It leaves the session first, then calls `cleanup()` to release SDK resources, and finally calls `DestroyZoomVideoSDKObj()`. The boolean is the `endSession` parameter of `leaveSession(bool endSession)`. The method leaves the session, and the host can use it to end the session for all participants. The example passes `false`.